Halfway through a nightly job, Aisha's network connection dropped. The job was sending her fintech team's conclusions on messages that Anthropic had flagged, and she can't tell whether the last request arrived. She was about to build a local ledger of sent requests to avoid submitting anything twice.

A plain retry is enough. With Respond to Review Case, the beta Claude API endpoint at `POST /v1/compliance/review/cases/{case_id}/respond`, only the first response to a compliance review case counts, and a request is safe to send again. If the case is closed and its response has the same field values, the API returns 200 and changes nothing. List order doesn't matter, so `["fraud", "cyber"]` and `["cyber", "fraud"]` in `policy_categories` match.

Aisha's retry must repeat the same values. A different response on a closed case gets a 400 with `case_closed` in `error.details.error_code`.